**I moved the wrong chat into my Claude Code project. If I delete the thread, it's like it never happened, yes?**

Not entirely. Deleting a moved thread doesn't erase what Claude already read from it. The project conversation, where Claude coordinates the work, and the project's other threads keep that information.

This holds for a thread created with **Move to project** from a claude.ai chat or a cloud session in Projects, which are in public beta. There's a side effect to know about before you click: choosing **Delete** in the thread's menu usually deletes the archived original chat or cloud session too. If the original is still in your archive afterward, you can delete it there.